Kwame manages AI tooling for a retail chain. He blocked a model in the policy on the company's Claude apps gateway, but a merchandiser's screenshot shows Claude Desktop still offering it in the list of models.

The gateway builds Claude Desktop's model list from the `availableModels` setting of the policy that matches the user. It drops any model the policy blocks with `deniedModels` or `availableModelsMatch: exact`, but that filter requires Claude Code v2.1.299 or later on the gateway server. The version to check is therefore the one on the server. After Kwame upgrades the gateway to v2.1.299 or later, the list served from `/user/bootstrap` leaves the blocked model out.

Writing the list by hand in the policy's `desktop` block is not a workaround. The gateway computes the model list itself and fails at boot if the block sets it.